**UUIDs OK as tab IDs? And may I hand a closed tab's ID to the next tab?**

UUIDs work. In the Claude API's browser use tool (`browser_toolset_20260801`), your application assigns each `tab_id` that it lists in the `browser_state` tab report, and any stable string qualifies if it's non-empty, at most 4,096 characters, and free of control characters (newlines included) and Unicode line or paragraph separators. Your automation library's page identifier or a simple counter would do just as well. Recycling is restricted: you can't reuse a `tab_id` while an earlier result still lists a tab with that identifier as open. Generating a fresh value per tab avoids the problem.